Ingrid wrote her daily review prompt assuming it would always run in the morning. One day her laptop stayed asleep until late evening, and the 9am review ran at 11pm, when it was no longer useful.

Local scheduled tasks in Claude Code Desktop do this because of catch-up runs. When the app starts or the computer wakes, Desktop starts one run for the most recently missed time within the last seven days. A task can therefore execute many hours after its scheduled time.

When timing matters, the guardrails belong in the prompt itself. Ingrid opens the task's **Edit** form and adds this to the instructions:

```
Only review today's commits. If it's after 5pm, skip the review and post a summary of what was missed.
```

A late run now has instructions for the evening case. Local scheduled tasks require Claude Desktop 1.1.5368 or later.